"Write the release announcement for Falcon," typed Diego, a developer at a logistics firm. Falcon is his team's internal name for a route-planning tool, and everyone in his office knows it. His request to Claude, Anthropic's AI model, never said what Falcon was, who would read the announcement, or what had changed.

The gap is context. Claude doesn't have any context about the user, the user's task, or the user's organization, much as a newly-hired contractor wouldn't. Diego's prompt, the instruction he writes for Claude, has to carry that background itself:

```
I'm a developer at a logistics firm. Falcon is our internal
route-planning tool, used by dispatchers. This release adds
weekend routes. Write a five-sentence announcement for the
dispatchers, who are not technical.
```

This version tells Claude about all three missing things: who Diego is, what the job involves, and how his company uses the tool.